Once Claude stops in a Slack thread with "You've reached a Claude Tag spend limit", the person to contact is the one who runs your organization's Claude account at claude.ai. Your Slack administrator may be someone else, so don't assume the request goes to them. Ask the Claude admin to raise the Claude Tag limit, which they do at `claude.ai/admin-settings/usage/claude-tag`.